**What does the second subskill of the Prior Authorization Review Skill actually produce?**

Subskill 2 of the Prior Authorization Review Skill in Anthropic's anthropics/healthcare repository is called "Decision & Notification," and its job is to generate the final authorization decision with its documentation. The content depends on the outcome. An approved request gets an authorization number, a denied request gets a denial rationale, and a pended request gets specific requests for documentation. Whatever the outcome, the subskill also generates a notification letter for the provider, documents a complete audit trail and assembles a final decision package. It starts from the assessment and recommendation produced by Subskill 1, and the skill's recommendations are drafts that require review by appropriate professionals.